The tres-rollup-rules skill of the TRES Finance plugin for Claude Code handles existing rollup rules in two ways during discovery. It skips any (account, assetKey, direction) tuple that an Active or Pending rule already covers. It also warns Claude never to judge an existing rule by its current match count alone. A rule that has been running has already rolled up its pool of sub-transactions into aggregated entries, so the live ones left over are only the recent unprocessed few, and a hard-working rule looks idle.